**Side by side: one Claude request in its non-beta and beta C# forms**

The Anthropic C# SDK offers two paths to the Messages API. Features behind an `anthropic-beta` header are beta features and use the beta path. The two requests look alike, so the differences are easiest to learn as a comparison.

| Part of the program | Non-beta | Beta |
|---|---|---|
| Namespace | `Anthropic.Models.Messages` | `Anthropic.Models.Beta.Messages` |
| Method | `client.Messages.Create(...)` | `client.Beta.Messages.Create(...)` |
| User message type | `UserMessageParam` | `BetaUserMessageParam` |
| Beta flag | none | listed in `Betas` |

Both versions start with `using System;` and `using Anthropic;`, and both create the client with `AnthropicClient client = new();`.

The non-beta version continues like this:

```csharp
using Anthropic.Models.Messages;
// ...
var message = await client.Messages.Create(new MessageCreateParams
{
    Model = "claude-opus-5-6",
    MaxTokens = 1024,
    Messages = [ new UserMessageParam { Content = "Hello, Claude" } ],
});
Console.WriteLine(message);
```

The beta version continues like this:

```csharp
using Anthropic.Models.Beta.Messages;
// ...
var response = await client.Beta.Messages.Create(new MessageCreateParams
{
    Model = "claude-opus-5-6",
    MaxTokens = 4096,
    Betas = ["<beta-flag>"],
    Messages = [ new BetaUserMessageParam { Content = "..." } ],
});
Console.WriteLine(response);
```

Replace `<beta-flag>` with the flag of the feature that you are using. Each namespace defines its own `MessageCreateParams`, so the imported namespace has to match the method being called.

A beta request that uses a tool feature adds a `Tools` property holding a `BetaToolUnion` array, written as `Tools = new BetaToolUnion[] { new BetaSomeTool { ... } }`. `BetaSomeTool` is a placeholder for the class of the particular beta tool.